**The Claude Code Review dashboard and our invoice show different amounts. Which one is right?**

Go by your Anthropic bill, which has the invoice-accurate spend. Cost figures on the Code Review analytics dashboard at claude.ai/analytics/code-review can differ from your organization's invoice. The costs in its **Repository breakdown** table, for example, are estimated at list price, before any discounts or credits, and include only reviews that Claude posted on a pull request.

Code Review is billed on token usage through usage credits, separately from your plan's included usage. The charges appear on the Anthropic bill even if your organization uses Amazon Bedrock, Google Cloud's Agent Platform, or Microsoft Foundry for other Claude Code features.